A GrowthBook feature flag may need a collision-safe key check at creation, an environment switched on or off, targeting rules, a progressive rollout with metric guardrails, or a draft revision taken through approval. Per its Claude marketplace listing, one plugin assigns each of these jobs to its flag management skills. Those skills belong to GrowthBook Skills.